Suppose the code execution tool writes a file early in a Claude turn, the Messages API pauses the turn with `stop_reason` `pause_turn`, and the file is missing after the application continues. That loss happens when the continuation request omits the container ID, because the request then starts a new container. The fix is to check whether the paused response includes a `container` and, if so, pass `response.container.id` as the `container` parameter. In the Python SDK:

```python
messages.append({"role": "assistant", "content": response.content})
continuation = client.messages.create(
    model="claude-opus-5-6",
    max_tokens=4096,
    messages=messages,
    tools=[{"type": "code_execution_20250825", "name": "code_execution"}],
    container=response.container.id,
)
```